The "Authentication Issues" table in the Zoom plugin's Meeting SDK troubleshooting guide has three rows. For "Auth failed", the possible cause is invalid credentials and the advice is to check the SDK Key/Secret. For "Token expired", the JWT is probably too old, and a fresh signature should be generated. For "Signature invalid", the wrong secret may have been used, so the SDK Secret should be verified.